A general counsel facing a huge data room is unsure which tool to reach for. Does he want to surface whatever problems are buried in there, or get the same questions answered for every contract?

Anthropic's `anthropics/claude-for-legal` repository treats these as separate jobs, and the `tabular-review` skill in its `corporate-legal` plugin says plainly that it is not issue spotting. The skill contrasts itself with `diligence-issue-extraction`, which "finds the 30 problems hiding in 2,000 documents", while tabular review "answers the same 15 questions about all 2,000 documents". It calls both legitimate because they answer different questions. For hunting hidden problems, the counsel would turn to `diligence-issue-extraction`. For a fixed list of questions answered consistently across every document, `/corporate-legal:tabular-review` is the fit.